**Questions and answers: inside the C++/CLI wrapper for the Zoom Video SDK**

These answers cover the wrapper used by WinForms apps in the UI Integration Guide for Zoom Video SDK Windows, which ships with the Zoom plugin in the anthropics/knowledge-work-plugins repository.

**How is the wrapper declared, and how does it store native objects?**
It is `public ref class ZoomSDKManager`. Native types stay hidden behind two `void*` members, `m_pVideoSDK` for the SDK itself and `m_pSessionHandler` for the native callback handler.

**How does native code hold the managed wrapper?**
Through the gcroot pattern, which turns native callbacks into managed events. A native class stores the managed reference in a `gcroot` member:

```cpp
class VideoPreviewHandler : public IZoomVideoSDKRawDataPipeDelegate {
private:
    gcroot<ZoomSDKManager^> m_managedHandler;  // Prevents GC
    
public:
    VideoPreviewHandler(ZoomSDKManager^ handler) : m_managedHandler(handler) {}
    // ...
};
```

`VideoPreviewHandler` derives from `IZoomVideoSDKRawDataPipeDelegate`, and `m_managedHandler` keeps the wrapper from being garbage collected.

**So do references run in both directions?**
Yes. The managed class refers to native objects with `void*`, and the native handler refers to the managed class with `gcroot<ZoomSDKManager^>`.

**What does the C++/CLI layer do, in order?**
First it creates the native SDK by calling `CreateZoomVideoSDKObj()`. Next it constructs a `VideoPreviewHandler` with its `gcroot<ZoomSDKManager^>`, and then it begins a Raw Data Pipe subscription to receive raw frames. From then on, every `onRawDataFrameReceived` callback leads to a YUV→RGB conversion and the firing of the `PreviewVideoReceived` event for C# code.